# Worked example: juggling sessions in the Claude Code VS Code extension

Priya works on a Mac and keeps several Claude Code conversations open as tabs in VS Code. Her extension and Claude Code are both at v2.1.339, and the **New Look** setting, which changes the design of the chat panel and sessions list, is on.

She begins by starting a fresh conversation with `Cmd+N` (`Ctrl+N` on Windows and Linux). This New Session shortcut works for her because she set `enableNewConversationShortcut` to `true` and has Claude focused. Both conditions are required.

Three commands introduced in extension v2.1.257 act on the session in the active Claude tab, and she uses all of them. Rename Session Tab lets her call the session "parser rewrite". Add Session Tab to Group files it under a session group, which can be one she picks or one she creates. Before lunch, Mark Session as Unread flags it as unread in the sessions list.

To visit her other work, she runs Next Session, which switches to the session below the current one in Session history. Previous Session goes to the one above. Both require Claude Code v2.1.339 or later with New Look on.

She then closes the parser tab by accident and presses `Cmd+Shift+T` (`Ctrl+Shift+T` on Windows and Linux). Reopen Closed Session brings back the Claude session tab she closed last. Had the last closed tab been a file, the same shortcut would have reopened that file.

Two more commands manage the extension itself. Priya runs Show Logs when she wants to view the extension's debug logs, and she runs Logout to sign out of her Anthropic account.